**Q: Can I point the Claude Desktop 3P telemetry export straight at our SIEM? It has its own HTTP ingestion API.**

Not if that proprietary format is all the platform accepts. Claude Desktop on third-party (3P) exports to a receiver that implements the OpenTelemetry protocol (OTLP) over HTTP, and the receiver has to handle both the protobuf and the JSON encodings. An OpenTelemetry Collector does this by default.

For a logging or SIEM platform that takes only its own HTTP ingestion format, put an OpenTelemetry Collector in between. It receives OTLP from the devices and forwards the data to your platform. Then set `otlpEndpoint` to the collector's address, not the SIEM's:

```json
{
  "otlpEndpoint": "https://otel-collector.example.com:4318"
}
```